# Troubleshooting: a Claude API telemetry destination shows `disabled`

**Symptom.** Your OpenTelemetry collector has stopped receiving spans from the Claude API, and the organization's telemetry destination (a `BetaTelemetryDestination`, part of the beta organization endpoints) has a `state` of type `disabled`.

**Impact.** The API delivers nothing to a disabled destination, and spans produced during that time are not delivered later.

**Diagnosis.** Read `state.reason`, a read-only field that says who disabled the destination and why. Then look at `delivery_health.traces`, which reports the most recent span delivery results for this destination.

- `caller`: someone sent an update that set `state` to `disabled`.
- `redirect`: the endpoint replied to a delivery with a 3xx status. The API never follows redirects, and one such reply disables the destination immediately. Point the destination at a URL that answers without redirecting.
- `sustained_failure`: deliveries kept failing, without a single success in between, for longer than a threshold. Anthropic configures that threshold and it is not part of the API contract, so don't build on a particular duration.
- `invalid_address`: failures lasted past the same threshold, and the latest failed delivery hit an invalid address.

**What counts as an invalid address.** Either the DNS answer says the hostname doesn't exist or has no address, or the address the API would connect to is reserved or not publicly routable. Loopback, link-local, private-network and cloud-metadata addresses are examples. The API does not connect to such an address, and it retries the delivery a bounded number of times. A DNS lookup that times out or hits a server failure is classed as a temporary DNS failure and is not an invalid address.